# Fleet inventory: scheduling CA replacements for three MCP tunnels

An operations team lists its Claude Enterprise MCP tunnels once a year. The tunnel stack never renews a tunnel's certificate authority (CA), and requests fail when the CA expires, so each row needs a procedure and a deadline.

| Tunnel | Deployment evidence | Procedure | Finish by |
| --- | --- | --- | --- |
| Billing | Docker Compose, `setup` service has `--register-ca` | Replace the CA that setup created | The CA's expiry date |
| Search | Helm, values set `caSecret` | Replace your own CA | More than 90 days before expiry |
| Wiki | Kustomize | Replace the CA of your server certificate | The CA's expiry date |

**Billing** was deployed with no certificate. The Helm equivalent is a values file with neither `caSecret` nor `serverCertSecret`. Setting either one rules that procedure out.

**Search** has the earliest relative deadline because the team supplied a CA and its key. On Docker Compose, `--ca-dir` on the `setup` service marks the same arrangement.

**Wiki** needs no inspection, since every `kubectl apply` or Kustomize install takes the server certificate procedure and uses the Helm steps. A Helm install lands in that row through `serverCertSecret`, and a Compose install through having neither flag on `setup`.

The inventory also records each install's name and location. Unless a step says otherwise, Helm commands assume `values.yaml` and the name `mcp-tunnel`, and Compose commands run in the deployment directory. An install with another name substitutes it in every step and command, linked pages included. Argo CD, `kubectl apply` and Kustomize fall back on the Helm instructions where they have none of their own.

One last column flags research preview tunnels, whose claude.ai page has a **Beta** badge or **Beta token**, or lacks **Connect tokens**. For those, "Upgrading from research preview" is read first.